**Q: I assume Anthropic's portfolio-rebalance-review skill will tell me whether a client's allocation is good or bad. Is that right?**

No. That skill, part of the Claude for Financial Advisors plugin, takes no suitability position. Its instructions have Claude present each drift, risk and concentration figure strictly as within or outside its governing reference (the band, model risk profile or stated tolerance it is measured against), and never as good or bad. The restriction covers the surrounding prose as well, so the Executive Summary, the notes and the chat reply "describe and never characterize." Prioritizing is a separate matter and is still required: the Executive Summary written in Step 6 has to say what matters most.